# Timeline: the life of a community skill in `legal-builder-hub`

`legal-builder-hub` is the Claude for Legal plugin that finds, vets and manages community legal skills, meaning skills written by people outside the first-party plugins. Its commands can be read as stages.

1. **Setup.** `/legal-builder-hub:cold-start-interview` conducts a practice profile interview and recommends a starter pack.
2. **Discovery.** A user searches watched registries for community legal skills with `/legal-builder-hub:registry-browser`. Suggestions can also come from `/legal-builder-hub:related-skills-surfacer`, which bases them on activity in other plugins.
3. **Evaluation.** `/legal-builder-hub:skills-qa` measures a skill against the Design Framework.
4. **Installation.** `/legal-builder-hub:skill-installer` installs the skill with trust checks.
5. **Upkeep.** Running `/legal-builder-hub:auto-updater` checks for updates to installed community skills. In addition, a scheduled agent named registry-sync checks the watched registries for updates periodically.
6. **Retirement.** Two commands, both backed by the skill-manager skill, handle the end. `/legal-builder-hub:disable` switches a community skill off and leaves its files in place, whereas `/legal-builder-hub:uninstall` uninstalls a community skill that was installed via the hub.

The registry-sync agent is an instance of a pattern used across Anthropic's `claude-for-legal` repository. Scheduled agents are kept under `<plugin>/agents/` as markdown files with a cron-style schedule, and teams can write additional ones for the watchers they need. Nothing has to be compiled first: the repository consists entirely of markdown and JSON and has no build step.